**`stop_reason` as the branching signal in Claude tool use**

`stop_reason` is a field on every Claude Messages API response in a tool exchange, and tool-using code reads it to choose its next step. The value `"tool_use"` means that Claude is waiting for a tool result, so the application has to run the requested tool and report the output. The value `"end_turn"` means that the content is natural language for the user. In Anthropic's single-tool calendar example with `claude-opus-5-6`, `"end_turn"` arrives on the second response, after the result has been sent. The Python SDK exposes the field as an attribute:

```python
print(f"stop_reason: {response.stop_reason}")   # tool_use
print(f"stop_reason: {followup.stop_reason}")   # end_turn
```